**Test requests in financial analysis with Claude**

A test request is a smaller version of the financial analysis that you eventually want Claude to run. Start with one, and scale up afterward. As an example, before asking about a long list of software companies, you might have Claude retrieve revenue and EBITDA margin for only a couple of them and check what comes back.